**Stopping Claude Tag from using an IAM role**

After an AWS role is disconnected from Claude Tag, two clocks run. Claude quits using the role in about a minute, across existing and new threads. Temporary credentials from a prior sign-in remain valid on the AWS side until expiry, up to 1 hour. Disconnecting also deletes the connection from the bundle that held it. To do it, open the **Cloud roles** table on the **Federated agent access** page, click **Remove** on the role's row, and confirm with **Remove role**.